A logistics firm runs route-planning agents from services written in several languages. Each team needs a "lift the spending limit" action, and the Go and PHP developers can't see how to send an empty value.

On Claude Managed Agents (beta), the limit is a session budget, and a session update carrying `"budget": null` removes it. Each SDK spells that null differently:

| SDK | Form |
|---|---|
| TypeScript | `budget: null` |
| Ruby | `budget: nil` |
| Go | `Budget: param.NullStruct[anthropic.BetaManagedAgentsBudgetLimitParam]()` |
| Java | `.budget(Optional.empty())` |
| C# | `Budget = null` |
| PHP | `requestOptions: ['extraBodyParams' => ['budget' => null]]` |
| Rust | `.budget(Nullable::Null)` |
| CLI | `--budget null` |

Go builds an explicit null struct, and PHP passes the null as an extra body parameter in the request options. In every language the work that the budget paused resumes, and the session can't take a new budget afterward.